**Surely the size of my output schema only affects token count, not speed?**

It can affect speed as well. For JSON outputs, the structured outputs feature configured with `output_config.format`, the Claude API compiles your schema before Claude runs. That compile step comes ahead of generation, and with a large schema it can add latency to the request.

So if you're timing an endpoint that extracts many nested fields from a document, count schema compilation among the possible sources of delay, alongside the time Claude spends writing the answer.

Token counting works with structured outputs and counts tokens without compiling the schema, so a token-count call doesn't include this step.